Every thirty seconds, a loop inside a food-truck menu planner asks whether the costing agent has stopped working. Most checks return nothing new. The developer would rather be told when something happens, and he asks what he must opt into first.

Webhooks in Claude Managed Agents replace that loop by notifying an endpoint of major state changes. They are a beta feature, and a single beta header is listed as required for them:

```
managed-agents-2026-04-01
```

A beta header opens access to experimental features before they enter the standard API. No second, webhook-specific header is listed.

To set up, he registers an HTTPS endpoint (port 443, publicly resolvable hostname) on the Webhooks page of the Claude Console and subscribes it to `session.status_idled`, which fires when the agent is awaiting input. He should subscribe before the event is needed, because events emitted earlier are never backfilled.